**The stream iterator as the source of `ValueError`**

The stream iterator, `for event in stream`, is what raises `ValueError` in a manual Python tool loop on the Claude API with `eager_input_streaming` enabled. It does so only for tool-input JSON that the SDK cannot parse at all; truncated or malformed input may parse into a partial object instead. The `try` block must enclose the stream, not merely `get_final_message()`.

```python
try:
    with client.messages.stream(
        model="claude-opus-5-6", max_tokens=64000, tools=tools, messages=messages
    ) as stream:
        for event in stream:
            print(event.type)
        response = stream.get_final_message()
except ValueError:
    ...  # re-issue the turn, with a retry limit
```